**One diff per change, with a status tag**

The one-diff-per-change practice keeps each latency change to a Claude API application as its own diff, so that each change's effect can be told apart. Every diff carries one of three tags. *Measured* means the change was timed and checked on the eval, the project's quality test set. *Quality not checked* means it was timed at most. The remaining tag is *proposed*.